**Speeding up a one-shot command on Agent Platform**

Minutes before each client call, Haruto, a consultant, runs a single Claude Code command that summarizes the client's codebase. His firm uses Google Cloud's Agent Platform. He wants the answer sooner, but a one-shot run gives him no prompt to type a toggle into.

Fast mode makes supported models up to 2.5x faster at a higher cost per token, and in non-interactive mode (`claude -p`) it is requested on the command line. Haruto passes Opus 5.6 or Fable 5.2 as `--model` and puts fast mode in `--settings`:

```bash
claude -p "Summarize this project" --model claude-fable-5-2 --settings '{"fastMode": true}'
```

On Agent Platform, Fable 5.2 requires Claude Code v2.1.322 or later and Opus 5.6 requires v2.1.354 or later. The model must run in the global region or the US or EU multi-region. Elsewhere, non-interactive sessions run at standard speed.